The holiday campaign is over, and a toy brand's marketing team has left dozens of recurring Claude jobs behind. A developer is asked for a script that finds them all, shows each one's settings, and removes the stale ones. He already holds a Compliance Access Key for the company's Claude Enterprise organization, so he starts there.

The Compliance API can't do this. It has no endpoint that lists scheduled tasks, none that retrieves one, and none that deletes one. What it does offer is the output: the remote session list returns cloud runs of Cowork scheduled tasks, and those session endpoints are read-only.

Users can delete a task at any time, but doing so also deletes the sessions that its runs started, with no recovery through the Compliance API. His useful contribution is to export any campaign transcripts worth keeping before the marketers clean up.